OpenTelemetry tracing for Claude API calls does not depend on picking a particular language, and neither do retries, streamed responses, or error handling. A Java team and a PHP team both get this support built in from the same kind of tool, an Anthropic client SDK. Whichever one they install, including the Rust SDK that is in beta, it is type-safe and follows the idioms of the language it was made for.